Delegation to subagents, where an orchestrator model hands parts of a job to a second model, was tested by Anthropic on 134 repository coding tasks in Claude Managed Agents in October 2026. The orchestrator was Claude Opus 5.5 and the subagents were Claude Haiku 5.5, both at `medium` effort. Claude Opus 5.5 working alone at `medium` spent $4.78 USD per attempt and passed 72.1%. Subagents with no added prompt gave $3.35 USD and 68.8%. A 113-word delegation prompt, set as the orchestrator's system prompt, gave $3.27 USD and 67.9%.